**Comparing two pointing inputs in the Claude Messages API: browser zoom and computer double-click**

The Claude Messages API defines a browser toolset and a computer toolset, and both have actions that take pixel positions as arrays of numbers. The arrays differ in length, in meaning and in whether they can be left out.

| | `BrowserZoomInput` | `ComputerDoubleClickInput` |
|---|---|---|
| Action | `zoom` | `double_click` |
| Effect | Returns a cropped, enlarged screenshot of a viewport region | Double-clicks the left mouse button |
| Position field | `region` | `coordinate` |
| Required? | Yes | No |
| Array length | Exactly 4 | Exactly 2 |
| Layout | `[x0, y0, x1, y1]` in viewport pixels | x from the left edge, y from the top edge |
| Second field | `tab_id`, optional string or null | `text`, optional string or null |

Zoom exists for close inspection. It crops the named region and scales it up, which helps with small icons, buttons or text. The four numbers are measured in the same viewport-pixel space as a full screenshot.

```json
{ "region": [100, 40, 300, 120] }
```

No `tab_id` appears in that input, so the zoom applies to the active tab.

A double-click acts on a single point. When `coordinate` is omitted, the click lands wherever the cursor currently is. The `text` field names a key combination to hold down while the action runs, such as `"ctrl"`, `"shift"` or `"ctrl+shift"`.

```json
{ "coordinate": [640, 360], "text": "shift" }
```

The two actions handle missing fields differently. Zoom has a fallback for the tab but none for the region, while double-click falls back to the cursor's position when it has no coordinate.